**From plan to graded agent: the order of events**

Anthropic's launch-your-agent skill takes a Claude Managed Agent from interview answers to evaluated runs, and files in `./my-agent/` mark each stage.

**After the interview.** Each primitive decision and its rationale is stored in `build-sheet.json`. The agent config is written to `agent.json` or `agent.yaml`, packages and networking to `environment.json`, and the rubric to `outcome.md`. The event that starts a run, `user.define_outcome` or `user.message`, has its payload in `kickoff.json`. Only a scheduled agent gets `deployment.json`, holding the cron schedule and initial events.

**At model selection.** The skill picks the newest Opus-class model by default, reasoning that quality comes first and runs still cost cents. A Sonnet-class model replaces it only at the explicit wish of a founder who wants cheaper or faster runs. The `speed: fast` setting is used only if the founder brings up latency.

**During launch.** The create calls are listed in order in `launch.sh` and `LAUNCH.md`. As objects come into being, their real IDs accumulate in `IDS.env`, bridging "planned" and "live" under these names:

```
AGENT_ID
AGENT_VERSION
ENV_ID
SESSION_ID
MEMSTORE_ID
VAULT_ID
DEPLOYMENT_ID
```

**At evaluation.** The folder `evals/` contains the golden set, in which every test case has its own folder with `input.*` plus `expected.md` or a known-good artifact. For each case, `run-evals.sh` creates a session and kicks it off. It then collects the grader's `outcome_evaluations[]` verdicts, along with usage, in `evals/results-<agent-version>.json`, a file named for the agent version that was tested.